**`data.id` in webhook events (Anthropic Java SDK)**

`data.id`, the generic identifier in webhook event data, was deprecated in Anthropic Java SDK 3.22.0, released 2026-12-14. In the same change, webhook event data gained named resource IDs, meaning fields whose names state the kind of resource they identify. `session_id` is one such field.